**Q: Quick count check. My message thread's create request has one cache breakpoint on `system`, one on `tools`, plus top-level `cache_control`. Continue requests omit `system` and `tools`, so those two slots free up, right?**

They don't. A Messages API request with `thread` (message threads, beta header `message-threads-2026-08-12`) may carry at most 4 `cache_control` breakpoints. The top-level one counts, and the breakpoints that the create request placed on `system` and `tools` count again on every continue request, even though you no longer send those fields. Your setup uses three, which leaves room for one more. A fifth returns a 400 with the error code `thread_unsupported_request`.

Spend the last slot with care, because a breakpoint that has been sent on a thread can't be moved or removed afterwards.